**Q: Quick history question: when did the Anthropic C# SDK first get a Foundry client? I've seen both December 1 and December 10, 2025.**

Both dates have a basis. The release history of `Anthropic.Foundry`, the Foundry package of the Anthropic C# SDK, listed the addition of the Foundry client under version 0.1.0, released on 2025-12-01, and again under version 0.2.0, released on 2025-12-10. The same duplication applied to the other feature of those releases, additional client methods for positional parameters, which also appeared under both versions. The earliest listed date for the Foundry client is 2025-12-01, with 0.1.0.